A deal's calendar can be anchored on six points: when the engagement is dated, when the Confidential Information Memorandum (CIM) is distributed, when indications of interest (IOIs) are due, when management meetings happen, when final bids are due, and when the deal is targeted to close. Those six make up the "Key dates" field that the deal-tracker skill, in the investment-banking plugin of Anthropic's anthropics/financial-services repository, captures for every deal.